Once a user uploads a photo of a failed print, a 3D-printer troubleshooting bot on Claude Sonnet 5.5 adds a filament-lookup tool to its `tools` list. The next request returns a 400 error: `The block is bound to a different conversation`.

This message is a preserved thinking failure. Preserved thinking governs whether the model can use a thinking block (Claude's reasoning from an earlier turn) that the app sends back to the Claude API. On models that have it, including Claude Sonnet 5.5, each block is tied to everything ahead of it: the `system` prompt, the `tools`, and all earlier messages. The API verifies this with a prefix check. Editing any of the three makes the block fail, and the request can get a 400 error.

The bot should keep `tools`, `system` and past messages identical between requests and only add to the conversation.